**Adding the wait tool to an agent that already has the advisor tool broke it. Easiest fix is to delete the advisor, I guess?**

Deleting it is one fix, but it carries conditions. The Messages API returns the 400 `cannot be used as an advisor in a request that uses async tools` when the advisor tool's `model` doesn't support async tools, and having the wait tool makes your request one that uses them.

You can either set the advisor tool's `model` to an advisor model that supports async tools, or remove the advisor tool from `tools`. If `messages` contain thinking blocks, both changes can fail the prefix check. Removing the advisor tool also has conditions of its own, so check how the advisor tool handles multi-turn conversations before you make either change.